When a shift lead at a call center goes on leave, Omar's automation should show who is responsible for each Zoom task and hand the work to someone else. He needs the permissions for looking up and changing those people.

Zoom's classic OAuth scopes, the named permissions an app is granted, include four for task assignees. The Zoom plugin in Anthropic's knowledge-work-plugins repository lists them in `classic-scopes.md`. `tasks_assignee:read` and `tasks_assignee:read:admin` cover "Get assignees of a task". `tasks_assignee:write` and `tasks_assignee:write:admin` cover "Add assignees to a task" and "Remove Assignee from task".

Omar's handover uses all three calls: get the current assignees, remove the shift lead and add the replacement. The write scopes do not list the lookup call, so he needs a read scope and a write scope.